"I couldn't find the Hendersons in Wealthbox — is Redtail their book of record, or do they go by another name?" is the kind of question Claude should ask when a household doesn't turn up in the first of two overlapping systems. Checking the second system instead is forbidden, because the advisor, not a search, decides where the household lives. The question comes once that first lookup returns, be it a match, multiple candidates, an empty result or an unreadable error. This rule belongs to the Ask-Once, Then Route Convention in the Claude for Financial Advisors `pre-meeting` skill.